Sidekick, Shopify's Claude-powered commerce assistant, translates natural language into complex analytics queries in ShopifyQL, Shopify's query language, combining multiple data sources for contextual insights. It also guides new merchants from store setup through SEO optimization to their first sale. Anthropic's Shopify case study lists both among Sidekick's functions; at the time of that case study, Sidekick used Claude Sonnet 4.5.